**Q: Which beta header for `mcp_servers` on the Claude API? Same on Google Cloud?**

Passing `mcp_servers` to the Messages API uses the MCP connector, which is in beta and requires a beta header. The Claude API and Claude Models on Google Cloud (Anthropic managed) accept the same three values, and you need one of them:

- `mcp-client-2026-11-21`
- `mcp-client-2026-09-15`
- `mcp-client-2025-11-20`

If you find `mcp-client-2025-04-04` in older code, that version is deprecated and isn't among the three. Other platforms have a shorter list: Claude Platform on AWS and Microsoft Foundry take `mcp-client-2026-11-21` or `mcp-client-2025-11-20`.